Lossless stream reconnect is a client pattern for Claude Managed Agents sessions. The client opens the stream, which buffers server-side, reads the full event history before touching the live events, and dedupes by event ID. With the TypeScript SDK, where `handle` is your own function:

```ts
const seenEventIds = new Set<string>()
const stream = await client.beta.sessions.events.stream(session.id)

for await (const event of client.beta.sessions.events.list(session.id)) {
  if (!event.processed_at) continue
  seenEventIds.add(event.id)
  handle(event)
}

for await (const event of stream) {
  if (!('id' in event)) continue
  if (!seenEventIds.has(event.id)) {
    seenEventIds.add(event.id)
    handle(event)
  }
  if (event.type === 'session.status_terminated') break
  if (event.type === 'session.status_idle' && event.stop_reason.type !== 'requires_action') break
}
```